**Claude Security rated SQL injection High in one repo and Medium in another. Is that a bug? Shouldn't one vulnerability type always get the same rating?**

That behavior is intended. Claude Security (in beta on Enterprise plans) does not derive severity from the category. It assigns Critical, High, Medium, or Low to each finding individually, according to how exploitable the issue is in your codebase, and it uses the project's threat model in that assessment. The same category can therefore land at different severities in different repos. SQL injection shows this well: behind a login, a flaw that lets an attacker read and change data is a typical High, while one that exposes only a few non-sensitive fields is a typical Medium.